# Preflight checklist for growing a Claude Enterprise MCP tunnel

Work through these checks before you touch any configuration. A route is the mapping from a name to an internal MCP server, and the tunnel stack is the set of tunnel components that you run.

- [ ] **Is the tunnel a research preview tunnel?** Look at its page in claude.ai for any of three signs: a **Beta** badge, **Beta token**, or a missing **Connect tokens** section. If one is there, read Upgrading from research preview first.
- [ ] **Does the server have a route already?** If so, skip the route work, because an Owner or Primary Owner only has to add the custom connector in claude.ai. If not, plan for both the route and the connector.
- [ ] **How many routes exist now?** Count them, and include any route that an authorization server will need. A total of 100 is the most that works. With more, the tunnel client can't connect and no route functions, so route 101 would cut off the first hundred as well.
- [ ] **Where does the tunnel stack run?** List every cluster and host, since each one needs the steps below.
- [ ] **Is Argo CD in use?** Turn off its automated sync for the duration of the steps.

With those answered, each cluster or host goes through four steps in order:

1. Check that the proxy's server certificate covers the route's new hostname.
2. Map the name to the server.
3. Check the proxy settings.
4. Apply the change to the running tunnel stack.